**Q: Even if extra background doesn't help Claude, it can't hurt, can it? Worst case it just gets ignored.**

Extra background has a cost. Every piece of context you add to a prompt pushes other pieces further into the middle of the context window. That middle region is the "attention dead zone", where large language models are more likely to miss information, because transformer attention patterns weight the edges more heavily. Suppose an important requirement sits near the end of your prompt and you append several more documents after it. The requirement is now somewhere in the middle. This displacement is why "just give it more context" is not always the answer when prompting Claude.